**A startup check for a farm co-op's agent**

Members of a farm cooperative reorder seed and fencing through an agent that operates suppliers' web stores. Staff can change the model in a settings file, and the developer wants the service to refuse unsupported choices at startup. It runs on Amazon Bedrock (bedrock-runtime).

The agent uses the browser use tool, declared as `browser_toolset_20260801` in a Messages API request. On bedrock-runtime, 13 models support it, and they form the allowlist:

| Family | Versions |
| --- | --- |
| Claude Fable | 5.2, 5.1, 5 |
| Claude Mythos | 5.2, 5.1 |
| Claude Opus | 5.6, 5.5, 5, 4.8 |
| Claude Sonnet | 5.6, 5.5, 5 |
| Claude Haiku | 5.5 |

Claude Mythos 5 stays off. The platform named simply Amazon Bedrock has a different list for the tool, so its entries shouldn't be copied into this check.